An admin for a multiplayer trivia game changed how its login tokens are signed, from ES256 to RS256, and clicked save. A minute later one player's Claude account login failed while another's worked.

That pattern fits the changeover period in Sign in with Claude, a Beta Service. Switching an app's **ID token signing algorithm** in the Claude Console takes effect within 2 minutes. Until then, an ID token might be signed with either ES256 or RS256. A library that accepts only one of them might reject a sign-in during that time.

An app that can accept both algorithms should do so for the duration of the switch. If the trivia game's library handles only RS256, some logins might be rejected until the switch has taken effect. The token header's `alg` value shows which algorithm signed a given token.